A solo developer wants one assistant to write itineraries and another to check them, and he would rather not copy identifiers between files by hand. The road trip planner quickstart for Claude Managed Agents does this with a roster, a list of agents that a coordinator can call on. The "Road trip planner" agent declares it in the frontmatter of `agents/roadtrip-planner.md`:

```markdown
---
name: Road trip planner
model: claude-sonnet-5
multiagent:
  type: coordinator
  agents:
    - ./plan-reviewer.md    # ant apply sends {type: agent, id, version}
---
```

The listed file defines a second stored agent, "Plan reviewer", which runs `claude-opus-5`. Because the roster names the reviewer's file, `ant apply` creates the reviewer first and turns the path into `{type: agent, id, version}`. One session then uses two models: the planner drafts on `claude-sonnet-5` and the review runs on `claude-opus-5`.